A business development manager receives a confidentiality agreement that protects only the other company's information, while his legal team insists that both sides be bound. The nda-review skill of Anthropic's commercial-legal plugin (claude-for-legal repository) classifies this as RED: stop, talk to legal first. An NDA is RED when it hits a position on the playbook's "never accept" list, or when the structure of the agreement is incompatible with the team's standard posture.

His case matches the skill's first example, a one-way NDA where the team's playbook requires mutual. The other two examples are a perpetual term where the playbook caps at a finite period, and governing law that appears on the "never" list. In each example, the team's recorded position is what makes the term RED.